**Decision guide: automatic caching, explicit breakpoints, or both**

The Claude Messages API gives you two ways to cache a prompt prefix. Automatic caching takes a single `cache_control` field at the top level of the request body and lets the system put the breakpoint on the last cacheable block. Explicit cache breakpoints put `cache_control` directly on the content blocks you pick. Four questions settle the choice.

**Which platform serves your requests?** Automatic caching works everywhere except Amazon Bedrock (`bedrock-runtime`). That platform answers a top-level `cache_control` with a 400 error, so explicit breakpoints are the way to cache there.

**Is the prompt a growing conversation?** Automatic caching fits multi-turn history, because one field covers it.

**Do parts of the prompt change on different schedules?** Use explicit breakpoints when separate sections change at different frequencies, or when you want fine-grained control over exactly what is cached.

**Do you need both?** The approaches are compatible. One arrangement marks the system prompt with an explicit breakpoint and leaves the conversation to automatic caching:

```json
{
  "model": "claude-opus-5-6",
  "max_tokens": 1024,
  "cache_control": { "type": "ephemeral" },
  "system": [
    {
      "type": "text",
      "text": "You are a helpful assistant.",
      "cache_control": { "type": "ephemeral" }
    }
  ],
  "messages": [{ "role": "user", "content": "What are the key terms?" }]
}
```

Count your breakpoints before combining. A request has 4 breakpoint slots, and the automatic breakpoint takes one of them. The request above uses two. A request that already carries 4 explicit block-level breakpoints has no room, and adding the top-level field returns a 400 error.